**Q: Can I run the cookbook's scheduled Agent SDK reviewer on a throwaway machine that's rebuilt every cycle? And which account should own the job?**

Use a persistent host. The Claude Cookbook's scheduled repository reviewer (Claude Agent SDK, Python) resumes its previous session each cycle, and resuming depends on two local files surviving between cycles:

- `.last_review_session`, the session file that the `scheduled_review.py` script keeps beside itself in its service directory
- the session transcript that the SDK writes under `~/.claude/projects/`, or under the `projects/` directory in `CLAUDE_CONFIG_DIR` when that variable is set

Without the session file, the script reviews cold instead of resuming. For the account, give the job a user whose file access is limited to what the review needs, and run every setup step as that same user.